**Q: I heard a Deloitte study found that code modernization raises a company's revenue by 14%. Is that the figure Anthropic cites?**

The number is right, but the claim is different. Anthropic's Code Modernization Playbook cites a Deloitte study, which it calls recent, suggesting that companies that embrace digital transformation initiatives have a 14% higher market value than companies that don't. The measure is market value, not revenue. The study also concerns digital transformation initiatives broadly, with code modernization given as an example of such an initiative. As the playbook words it, the study "suggests" this difference between the two groups of companies.